`CreateWorkspace`, `ListWorkspaces`, `GetWorkspace`, `UpdateWorkspace`, and `ArchiveWorkspace` are the workspace IAM actions of Claude Platform on AWS, all under the `aws-external-anthropic` service prefix. Each one authorizes a single API route.

| Action | Route |
| --- | --- |
| `CreateWorkspace` | `POST /v1/organizations/workspaces` |
| `ListWorkspaces` | `GET /v1/organizations/workspaces` |
| `GetWorkspace` | `GET /v1/organizations/workspaces/{id}` |
| `UpdateWorkspace` | `POST /v1/organizations/workspaces/{id}` |
| `ArchiveWorkspace` | `POST /v1/organizations/workspaces/{id}/archive` |

`ListWorkspaces` is an account-scoped action.